A Claude Code plugin settings file ending in plain `.md`, with no `.local`, might end up committed, which is why user-local files should carry the `.local.md` suffix. The file also belongs in `.claude/` and no other directory, and its name should match the plugin's name exactly rather than vary. Together these give the format `.claude/plugin-name.local.md`. The rules and warnings come from the file naming best practices of the plugin-settings skill, part of the plugin-dev plugin in anthropics/claude-plugins-official.